**Q: I'm new to agents. Is there a short Claude Managed Agents example where the agent keeps running tests and repairing code until things pass?**

Yes, `CMA_iterate_fix_failing_tests.py` in Anthropic's claude-cookbooks repository. It teaches a do → observe → fix loop on a failing test suite and runs in about 2 minutes. Its sample input is the `iterate/` directory under `managed_agents/example_data/`, which contains a tiny `calc.py` package with three planted bugs and the matching test file. One of the failures is downstream of another. A careful agent therefore fixes the root cause and watches the second test pass on its own.